**Q: When a customer needs something urgently, does the Infor Industry AI for Claude plugin just enter the order in M3 and promise whatever date they asked for?**

It does more checking than that, and it does not promise every date. The `m3-customer-service-rep` component runs a customer service rep's rush or expedited orders in Infor M3. It captures and creates the order, and it checks credit, stock and supply. On the delivery date, the Claude marketplace listing gives two outcomes: "meet the requested date or say honestly that it cannot be met." The listing also says that every change the plugin makes is behind an explicit yes, and that the M3 connector (M3 BE MCP) is required.